# How to build a custom Claude Code theme from the `/theme` picker

Claude Code includes an interactive editor for custom themes, so you can create one without writing JSON first.

1. Run `/theme` in a Claude Code session. The list combines three kinds of entries: built-in presets, custom themes you defined earlier, and themes supplied by installed plugins.
2. Move to the end of the list and select **New custom theme…**.
3. Give the theme a name.
4. Choose the color tokens to override. A token is a named color in the interface, such as `error` for error messages. The editor shows the tokens with a live preview.

## Changing the theme later

To reopen the interactive editor, highlight the custom theme in `/theme` and press `Ctrl+E`.

You can also work on the theme's JSON file under `~/.claude/themes/` in a text editor. Claude Code monitors that directory and reloads when a file appears or changes, which means the running session picks up your edits with no restart. Should your very first theme file be missing from `/theme`, a single restart of Claude Code is the remedy.

## Writing colors by hand

Values in the file's `overrides` object can take any of these forms:

| Form | Example |
| :- | :- |
| `#rrggbb` | `#ff5555` |
| `#rgb` | `#f55` |
| `rgb(r,g,b)` | `rgb(255,85,85)` |
| `ansi256(n)` | `ansi256(203)` |
| `ansi:<name>` | `ansi:red` |

For the last form, `<name>` must be one of the 16 standard ANSI color names, of which `red` and `cyanBright` are two. Claude Code ignores tokens it does not recognize and color values that are invalid, so check both when an override has no visible effect.